Long clean-up jobs are the daily work of a genealogy site, where an assistant merges duplicate family-tree records. The developer has a better prompt ready but keeps postponing the release until late at night, afraid that changing the instructions will wreck jobs that are halfway through.

Waiting is unnecessary with Claude Managed Agents. The assistant is an agent (a persisted, versioned configuration), and each job is a session, a stateful interaction that references the agent. A `POST /v1/agents/{id}` that changes the agent creates a new immutable version and leaves the earlier one as it was, so sessions already running on the old version are not broken.

The improved prompt reaches new work: sessions created afterwards with the string shorthand (`agent="agent_abc123"`) or without a `version` get the latest version at creation time. Sessions created with an explicit `version` use that version.